**Q: Is splitting a Claude support prompt into sections actually useful, or is it just neatness? I could draft the whole thing in an afternoon.**

It has practical value. For a complex Claude customer support prompt, the recommended method is to break it into subsections and write one at a time. Take each task the agent performs and work out, step by step, which prompt parts Claude needs to do that task well. Anthropic's car insurance example starts with the "Greeting and general guidance" task and adds the other parts afterward.

The payoff shows up during debugging. If greetings come out wrong, you adjust the greeting part quickly and leave the product information untouched, instead of reworking the overall prompt.